Saving the first credential for a service in Claude Tag turns it on immediately across all workspaces and channels, so an admin who wants it limited should look at where the new connector applies before saving. The credential is the key made in Claude's own account in that tool, pasted into a new connector after clicking **Add**. This behavior applies to credentials added in **Organization settings > Claude Tag**, under **Claude's access**, on the **Claude's connectors** tab.